**SCIM PATCH request for smart report filters in Claude Enterprise**

A SCIM PATCH request can set a user's department and cost center, the attributes that Claude smart reports can be filtered on. It keeps the existing structure for user updates and adds the new attributes, here with one `replace` operation each:

```
{
  "schemas": ["urn:ietf:params:scim:api:messages:2.0:PatchOp"],
  "Operations": [
    { "op": "replace", "path": "urn:ietf:params:scim:schemas:extension:enterprise:2.0:User:department", "value": "Finance" },
    { "op": "replace", "path": "urn:ietf:params:scim:schemas:extension:enterprise:2.0:User:costCenter", "value": "CC-1234" }
  ]
}
```

The request sets the department to "Finance" and the cost center to "CC-1234".